**Terms accepted, yet no list version comes back**

Accepting the Enterprise Frontier Safeguards (EFS) terms meets only one of two requirements for downloading the eligibility list. The other is approval to offer EFS. Also verify that the request doesn't use a credential from your internal organization. These checks apply when the newest-version request returns 404 or an empty `data` list. If the error continues or the list is empty, your Anthropic account team takes it from there. Platforms whose customers apply to Anthropic directly should expect the 404 and leave it.